A document-translation service needs more throughput. Its organization on Claude Platform on AWS has customer-managed encryption keys (CMEK) turned on. The admin has confirmed that his IAM principal holds both `aws-external-anthropic:ListAccountRateLimitIncreaseRequests` and `aws-external-anthropic:CreateAccountRateLimitIncreaseRequest`, but the **Rate limits** page in the Claude Console still says **Contact sales**.

More IAM debugging won't help. The **Request higher limits** form is unavailable to organizations with CMEK turned on, HIPAA readiness enabled, or a Zero Data Retention (ZDR) arrangement. For them the page shows **Contact sales**, or the form returns an error on sending, even with both actions granted.

He sends the details the form would collect (models, peak tokens per minute, use case and reason, expected monthly spend, contact email) to his Anthropic account representative or to Anthropic support at support.claude.com. Organizations without those settings may take this route too.